Users of a stdio Model Context Protocol (MCP) server in a Claude Code plugin can keep credentials in a file instead of exporting each variable. Either of two commands loads it:

```bash
source .env
export $(cat .env | xargs)
```

The file must also be listed in `.gitignore`. This option, the `.env` file, is part of the documentation template in the authentication reference of the plugin-dev toolkit's mcp-integration skill.